**Pull request description: handle `output_config` correctly around compaction**

*Context.* Our data-cleaning agent calls the Claude Messages API and recently adopted on-demand compaction (beta `compact-2026-09-04`). It requests a summary with the `compaction` parameter, then replaces the old messages with the returned `compaction` block. Two fields under `output_config` needed attention.

*Change 1: stop sending the remaining budget.* The agent uses a task budget and used to send `output_config.task_budget.remaining` on every call. The API answers with a 400 error when that value accompanies the `compaction` parameter, and again when it accompanies the block on a later request. The builder now omits `remaining` from the compaction request and from every request that includes the block.

*Change 2: set a top-level effort.* Partway through a job, the agent sets a per-message effort level in a `role: "system"` message. When that message falls in the summarized range, the level doesn't carry over. Turns then run at the request's `output_config.effort`, and we weren't setting one, so they ran at the model's default. We now set the top-level value so that the fallback is deliberate. It applies until a later message sets a level.

*Change 3: restate the level.* After a compaction, the agent appends the next new `user` turn, then a `role: "system"` message repeating the effort level and any instruction that still matters. That message is never pruned from the history afterward.

*Out of scope.* We keep no turns after the block. Keeping recent turns raises its own question of where the system message goes, which needs a separate review.